Success status alone does not prove that a plugin zip arrived whole: the Claude Enterprise Plugins API can answer `200` on an incomplete download and gives no archive size to compare against. Python code should therefore open the saved file as a final check. The save itself happens in a `with` block, where `stream_to_file` is called on the response from the Python SDK's `with_streaming_response.download`:

```python
client = anthropic.Anthropic()

plugin_id = "plugin_01Hq3vX8kZcN2mB7pR4tY9wL"
version_id = "pluginver_01Jd5sK2nQ8wE4rT6yU1iO3p"

with client.organization.plugins.versions.with_streaming_response.download(
    version_id, plugin_id=plugin_id
) as response:
    response.stream_to_file(f"{plugin_id}_{version_id}.zip")
```